**Q: I always understood `.claude/settings.local.json` to be my personal file that Claude Code never gates behind trust. A teammate committed one, and now its allow rules aren't applied. Why?**

Your understanding holds for the normal case. `.claude/settings.local.json` is usually your own file, so Claude Code applies its allow rules and additional directories without the workspace trust step.

Committing it changes that. When the file is tracked in git, Claude Code treats it as supplied by the repository and holds its rules until you trust the folder. The same happens when `.claude` is a symlink. Accept the trust dialog for the folder and the held rules apply.